An event-planning platform has an agent that launches workflow runs to compare venues. A user-requested cleanup checks that the agent is resting and then files the session away. Some cleanups return a 400, and others succeed but cut a comparison short.

In Claude Managed Agents, polling `client.beta.sessions.retrieve(session.id)` (TypeScript SDK, beta namespace) until the status is no longer `running` is the usual guard before archiving or deleting. That check is not enough while a workflow run is open in the session. A call to `sessions.archive()` or `sessions.delete()` might return a 400 even when the status is `idle`, and an archive that succeeds ends the run.

Before either call, the platform should do one of two things. It can ask the agent to stop its runs, or it can wait until each run has ended. Waiting suits the cases in which the venue comparison should finish.